**Q: Our company gets Claude through Google Cloud. Where do I find my Anthropic API key so I can log in to Claude Code?**

You won't need one. When Claude is purchased through Google Cloud, both Claude Code and Claude Desktop connect to Claude by way of your company's own Google Cloud project. Authentication uses Google Cloud credentials in place of an Anthropic API key, and the charges for what you use come from Google Cloud. What you need from your team is the ID of that project and access to it for your Google Cloud account.